When a provider manages PgBouncer, or you reload it instead of stopping and starting it, the self-hosted Claude Managed Agents servers need an immediate restart after the switch to session mode that precedes a 0.20.0 upgrade. Skipping this can leave sessions unresponsive for several minutes. Docker Compose users go to the running stack's directory and restart the server's service, using the name that matches the running release:

```bash
docker compose restart cma-server
# 0.15.0 or earlier
docker compose restart cma-onprem
```

Kubernetes users restart the server Deployments by their role label:

```bash
kubectl -n cma-server rollout restart deployment -l anthropic.com/role=server
```